**Q: The main agent has three scripts going and I only want to stop one. Interrupting feels like overkill. Is there a gentler option?**

Yes, you can ask the agent. In a Claude Managed Agents session with async tools (beta, header `managed-agents-2026-04-01`), send a `user.message` that asks the agent to end that part of the primary thread's work, for example "Please end the deploy script and keep the others running." The agent can list the thread's open scripts and end one of them, and the server then closes that script's open calls.

This is a request, and the agent might not carry it out. When the script must end, send `user.interrupt`. The interrupt is broader, since it ends every open script of the threads that it reaches.